**Q: Which Zoom scope for creating, reassigning and deleting IQ conversations?**

Use the classic OAuth scope `iq_conversation:write` or its admin variant, `iq_conversation:write:admin`. The Zoom plugin's `classic-scopes.md` reference in the anthropics/knowledge-work-plugins repository associates both with four conversation write operations in Zoom IQ. Two of them add a conversation: one by file ID or download URL, the other by meeting record URL or meeting UUID. Reassignment is handled by the API that updates a conversation's host ID to a new host ID, given the conversation ID. Removal is Delete conversation by conversation ID. Each of the four is also listed in a version marked [Deprecated].